The `{domain}.{action}` convention governs the type strings of persisted events in Claude Managed Agents (beta). In `agent.message`, `agent` is the domain and `message` follows the dot, and `session.status_running` has the same form. The two preview types used by event deltas for live response text, `event_start` and `event_delta`, are the exception to this convention and contain no dot.